**My compaction code hasn't changed, but the Claude API labels its preserved-thinking breaks differently from one conversation to the next. Do I have three separate bugs?**

If your code summarizes older turns and keeps the recent ones verbatim, it can be a single cause. Preserved thinking requires the history before a replayed `thinking` block to stay unchanged, and the diagnosis header names a violation with a pattern word. For summary-plus-tail compaction, that word depends on how much was removed. One code path can yield `tail_kept` on one conversation, `compaction_summary` on another, and `unknown` with `kind=blocks_replaced` on a third.

So don't key on a single pattern word. Look at the kind, which will be `blocks_removed` or `blocks_replaced`, and read it together with the attribution lines from the `prefix_diff.py` script, such as `messages[i..j] replaced by 1 message(s)`.